**`foreign_geometry` in the claude-for-manufacturing geometry estimate**

`foreign_geometry` is one value of `document_integrity.result` in the geometry estimate contract of the claude-for-manufacturing plugin. The `document_integrity` check lists bodies and sketches around each design step, because the Fusion connector can replay an earlier script and add geometry nobody asked for. The contract is firm about the consequence: an estimate with `foreign_geometry` is not emitted as a usable estimate. The design step failed, and the estimate exists only to report that failure.